**`session.status_idle` plus an empty run set**

`session.status_idle` marks finished work in a Claude Managed Agents (beta) session with dynamic workflows only when its `stop_reason` is `end_turn` and no workflow run is open at that moment. A run paused by an interrupt is still open. The first idle meeting both tests is the finish, except when the client's own request, an interrupt for example, caused it. This Python SDK check covers the two tests but not that exception; `open_runs` holds the IDs of runs created and not yet ended.

```python
case "session.status_idle":
    if not open_runs and event.stop_reason.type == "end_turn":
        break
```